A business intelligence developer already parses chat figures and Cowork figures from her company's Claude usage feed. A further block has turned up in the rows, and she expects to write two more parsers for it.

She can reuse the ones she has. In the Claude API's List User Activity endpoint (`GET /v1/organizations/analytics/users`), `chat_cowork_unified_metrics` records activity while the member had Chat and Cowork unified turned on, which means Cowork's features inside claude.ai chat. It splits into `chat` and `sessions`. In the example response, `chat_cowork_unified_metrics.chat` has the same fields as `chat_metrics`, such as `message_count` and `distinct_conversation_count`. Likewise `chat_cowork_unified_metrics.sessions` has the same fields as `cowork_metrics`, such as `action_count` and `file_edit_count`.

Her code should allow for the object being null or missing, since it is omitted where Chat and Cowork unified is not available. The endpoint requires a Claude Enterprise plan and a `read:analytics` API key.